**Code review: a paging loop for List Plugins**

The script under review collects the Plugins of a Claude Enterprise organization from the Claude API endpoint `GET /v1/organizations/plugins` and is meant to run nightly. The Plugins API is unavailable to Claude Platform (Claude Console) organizations and to those with HIPAA readiness enabled.

```python
import os, requests

URL = "https://api.anthropic.com/v1/organizations/plugins"
HEADERS = {
    "anthropic-version": "2026-10-21",
    "Authorization": f"Bearer {os.environ['ANTHROPIC_API_KEY']}",
}

plugins, params = [], {}
while True:
    body = requests.get(URL, headers=HEADERS, params=params).json()
    plugins += body["data"]
    if len(body["data"]) < 20:
        break
    params["page"] = body["next_page"]
```

**Bug: the stop condition.** The loop treats a page with fewer than 20 items as the last one. List Plugins may return fewer than `limit` Plugins, even an empty `data` array, while `next_page` is still set, so this code can drop results silently. Stop only when `next_page` is null.

**Page size.** With no `limit`, the default of `20` applies. The parameter ranges from `1` to `100`, and the maximum reduces the number of calls. That is worthwhile because the limit of 300 requests per minute is shared by all Plugins API `GET` and validation requests for the organization the key was created in (the parent organization, if the key has none of its own).

```python
plugins, params = [], {"limit": 100}
while True:
    body = requests.get(URL, headers=HEADERS, params=params).json()
    plugins += body["data"]
    if body["next_page"] is None:
        break
    params["page"] = body["next_page"]
```

**Suggestion.** If the job needs only newly created Plugins, bound the creation time. `created_at[gt]`, `created_at[gte]`, `created_at[lt]` and `created_at[lte]` each take an RFC 3339 timestamp and can be used together.